**I want to stop my API key from being filled into request bodies, but there's a long session running. Will changing that reset the header setting, and do I need to restart?**

Neither happens. For an environment variable credential in a Claude Managed Agents (beta) vault, `injection_location` has two booleans, `header` and `body`, that say where in an outbound request the secret is substituted. Updates merge one field at a time, so sending `{"body": false}` as the `injection_location` turns off body substitution and keeps `header` as it was.

A running session handles the change like a secret rotation: its credentials are re-resolved with no restart, and the new locations govern its subsequent outbound requests. At least one location has to remain enabled, so an update that would disable both returns a 400 error.